**Filtering files by `scope_id` for a Claude Managed Agents session: is a beta header needed, or does the plain Files API list handle it?**

The header is required. Filtering `GET /v1/files` by `scope_id` depends on the `managed-agents-2026-04-01` beta header, so call the beta list method and pass the header explicitly. Here it is in Python, with the session ID as the scope:

```python
files = client.beta.files.list(
    scope_id="sesn_abc123",
    betas=["managed-agents-2026-04-01"],
)
for file in files:
    print(file.id, file.filename)
```

The result is the set of files scoped to that session. On the command line, use `ant beta:files list`. Other SDKs spell the filter differently: `scopeId` in Java, `scopeID` in PHP, and `ScopeID` in C# and Go. Claude Managed Agents itself is a beta feature.